A support agent named Dev is tidying up his Claude setup. He deleted a workflow that one teammate sent him personally, but another one, which a shift lead sent to the whole support team, can only be switched off.

The second item is a skill shared with a group, and this is how it is meant to work. A skill is a packaged workflow that Claude can use. In a Claude organization with group sharing enabled, any user can share a skill with an entire group, and no owner approval is needed. It lands in each recipient's "Shared with you" section, the same place as skills shared with individuals. The difference is in removal: recipients can disable or delete a skill shared peer-to-peer, while a group-shared skill can only be disabled. Dev should disable it in **Customize > Skills** if he doesn't use it.